Some clinic case types may not suit an AI plugin at all, and Anthropic leaves that judgment to each clinic. The areas of concern are those with heightened confidentiality that call for additional safeguards: domestic violence, criminal defense, immigration, and certain family and civil rights matters. Checking for them with the supervising attorney and the school's IT / ethics office is one of the preconditions listed in the Claude for Law School Clinics README.